Before every commit, Diego pastes the same instructions into Claude Code from a notes app: run the tests, run the linter, then commit. Two teammates have asked him to message them the text, and each now keeps a slightly different copy.

A skill is the Claude Code feature for reusing a workflow like this. Saving a `SKILL.md` file in `.claude/skills/<name>/` creates a `/name` skill that the entire team can use, so the folder name becomes the command.

Diego wants a command called `/ship`, so he writes his test, lint and commit instructions into this file:

```
.claude/skills/ship/SKILL.md
```

From then on, he types `/ship` in Claude Code instead of pasting from his notes. Skills are plain Markdown, which means colleagues can adopt them immediately. Diego posts the file in the team channel with a one-line description, a step that takes approximately five minutes per skill.